**Q: Our litigation team lives in Google Sheets, not Excel. Does the /claim-chart skill force us into XLSX?**

No. The /claim-chart skill, part of the litigation-legal plugin in Anthropic's claude-for-legal GitHub repository, builds element-by-element charts for patent claims and civil causes of action. It tells Claude to ask whether the team works in Excel or Google Sheets and to produce the spreadsheet in that tool. For either one, the design is borrowed from the `tabular-review` skill in the corporate-legal plugin. Four things carry over from that skill: the cell-level citation model, color coding based on each cell's state, the `Verified` column, and the schema sheet.